# How to start the stress test in the Claude Code Migration Kit

These steps cover the opening of `prompts/03-stress-test.md`, the prompt in Anthropic's Claude Code Migration Kit that tests a migration rulebook on real files before the full translation fan-out.

**1. Fill in the placeholders.** There are five: `[3]` (the file count), `[target language]`, `[target formatter]`, `[implementer model]` and `[reviewer model]`. Take the two model names from the Model plan signed off at the feasibility gate.

**2. Have `.claude/settings.json` ready.** The prompt tells Claude to check this file and never to install or overwrite it. When the file is missing, Claude stops until you install `templates/settings.json` or your explicit waiver is recorded in the deviation log. When it carries deny rules for the migration's expensive commands, Claude continues silently. Claude halts and asks if there are no deny rules at all, or if it can't tell whether you sanctioned the contents.

**3. Expect a named model on every subagent call.** Translators and the pilot implementer run on the implementer model. Reviewers and the diff inspector, the context that compares translations, run on the reviewer model. Fixers use the implementer model unless the Model plan says otherwise. A call that inherits the session default is a deviation and has to be logged.

**4. Let scores choose the files.** The instruction is to pick "by criteria, not taste". Candidates are scored on how many of the rulebook's riskiest sections and gap inventory rows they exercise, and the top `[3]` are taken. The prompt's reasoning is that easy files give a clean diff and a useless step.

**5. Review the selection at the gate.** The chosen files, their scores and file:line proof go into a report under `migration/stress-test/`. Its commit is queued for you, because commits are denied in-loop by design.